An academic cardiologist began with background research only, liked the results, and now wants the entire trial document without repeating the earlier work. After the clinical-trial-protocol-skill from Anthropic's anthropics/life-sciences repository generates its research summary, it displays a completion message with four key findings: the number of similar trials found, the recommended pathway, the number of FDA guidance documents identified and the recommended study design. It then offers two options:

```
1. Continue with full protocol generation (steps 2-5)
2. Exit and review research summary
```

He picks option 1. That sets `execution_mode = "full_protocol"` and starts the full workflow from Step 2, which generates protocol sections 1-6. The workflow begins there because Step 0 (collecting intervention information) and Step 1 (research) are already complete.